**A colleague sees Claude models listed by name in Claude Desktop's Setup, some tagged (global), and I don't. What decides that?**

Your provider does. Claude Desktop v20.12914.0 (2026-12-31) added Claude models by name to the model list in Setup for third-party (3P) deployments. The release also added them in the Enterprise Admin Console for Amazon Bedrock outside the US. Names don't show for Bedrock Mantle, AWS GovCloud, or Vertex AI in a single region, so check whether you are on one of those.

The tag matters when you choose: a model marked (global) lets AWS process requests in any region.